Subscribers to a coffee-delivery service see a Claude-powered cancellation flow whose canned offers and apologies were written by the marketing team. An engineer wants an automated loop to tune that wording, and marketing worries about sentences changing without anyone reading them.

In the eval hill-climbing loop for Claude apps (`/claude-api hillclimb`), the default is to apply each round's change and let the user review the result afterward. This case calls for the other mode, where each round's diff is shown for a yes or no before it runs. That mode is recommended when the artifact being changed is customer-facing copy, when it is legal, medical or regulated content, or when the user has said a human must own it. The cancellation text is customer-facing copy.

The engineer picks per-round approval at plan sign-off, and the choice is stored as `approve_each_round` in the loop's `_state.json` file.